**Deployment runs: two read methods, two spellings**

Deployment runs are a read-only resource in Claude Managed Agents (beta), offering `list` and `retrieve`. The resource name depends on the SDK language:

```
client.beta.deployment_runs.list       # Python
client.beta.deployment_runs.retrieve   # Python
```

```
client.beta.deploymentRuns.list        // TypeScript
client.beta.deploymentRuns.retrieve    // TypeScript
```

The methods themselves match, in line with the general rule that Python and TypeScript use identical Managed Agents method names under `client.beta.*`.